The Recon Agent is Outtake's cyber investigator, and it is built on Claude. According to the claude.com description of the webinar "Long Running Agents: How Outtake built a cyber investigator on Claude", the agent starts from a single threat indicator and traces it to the full adversarial network behind it. The description says this takes minutes.